**Q: I'm new to edtech contracts. When a data processing agreement involves student records, what does the claude-for-legal privacy plugin say has to be in it?**

The relevant piece is the dpa-review skill in Anthropic's privacy-legal plugin. Its FERPA check applies to education records held by a school or by a service provider acting for a school. Where that condition is met, the skill says the Data Processing Agreement (DPA) needs three things. The first is a "school official" / directory-information framing consistent with 34 C.F.R. § 99.31. The second is parental-consent flow-through. The third is handling of state student-privacy analogs, for which the skill names NY Ed Law 2-d, CA SOPIPA and IL SOPPA.